Jonah composes background music for small video producers, and he worries that cheap AI output makes his judgment about purpose and style irrelevant. Claude Academy's AI Fluency for Creative Work course argues the reverse. It uses two lenses for analyzing creative practice. The Production Lens covers production constraints, the baseline costs of Time, Effort and Resources, and how technology acts on them. As those constraints fall, the dimensions of the other lens, the Value Lens, matter more, not less. When baseline output is cheap, the differentiator is what the work is for and what makes it specific. For Jonah, that means asking two questions of each commission: what this piece of music is meant to do for the video, and what makes it particular to that video.